**I'm new to Claude Code. I set a couple of telemetry opt-out variables and some commands vanished. Are those connected?**

They can be. Certain Claude Code features are switched on by feature flags, which Claude Code fetches from Anthropic. It skips the fetch in a session where one of these environment variables holds a value that turns fetching off:

- `CLAUDE_CODE_DISABLE_FEATURE_FLAGS`
- `DISABLE_TELEMETRY`
- `DO_NOT_TRACK`
- `CLAUDE_CODE_DISABLE_NONESSENTIAL_TRAFFIC`

Which values count is defined per variable. Without the fetch, flag-gated features such as `/import`, `/skill-doctor` and channels aren't available. Look for the variables in your shell and under the `env` key of your settings files. Other conditions, like running on a third-party provider, can skip the fetch too.